Drivers for a parcel courier tap a button to get a one-line summary of delivery notes, written by Claude. They report waiting at the door for it, and the finance team says that the feature costs more than planned. The developer has been cutting sentences from the instructions one by one, with little to show for it.

Both complaints fall under latency (the wait for a response) and cost. On Claude Platform, Anthropic names model choice as another lever for these two goals: selecting a different model can sometimes improve them more easily than prompt engineering does.

"Sometimes" is the condition, so a switch carries no guarantee. The developer can leave the prompt unchanged, run it on a different Claude model, and compare wait time, spending and summary quality with the tests already used to judge the feature.